A cache write in Claude prompt caching is the charge for storing prompt content the first time so later API requests can reuse it. It comes in two durations. The 5-minute write is billed at 1.25x the model's base input price, and the 1-hour write at 2x. On Claude Opus 5.6, with base input at $4 per million tokens, that means $5 and $8 per million tokens. The 5-minute cache saves money after one read, while the 1-hour cache needs two reads.